The top-level `notes` field of `benchmark.json`, the Benchmark mode output of skill-creator in Anthropic's claude-plugins-official repository, holds freeform observations from the analyzer. The schema's four sample notes flag an assertion that passes in both configurations, an eval with high variance, expectations that without-skill runs consistently fail, and a trade-off between execution time and pass rate.

```json
"notes": [
  "Assertion 'Output is a PDF file' passes 100% in both configurations - may not differentiate skill value",
  "Eval 3 shows high variance (50% ± 40%) - may be flaky or model-dependent",
  "Without-skill runs consistently fail on table extraction expectations",
  "Skill adds 13s average execution time but improves pass rate by 50%"
]
```